Cloud deployment, web interfaces and access to modern data science tools are three payoffs that Anthropic links to moving code into a newer language. For cloud deployment, the example is a bank's transaction processing system going from C to Java. For web interfaces, it is a VB6 application turned into C#/.NET. For data science integration, it is a Perl data processing pipeline rebuilt on Python frameworks. Anthropic's Code Modernization Playbook groups these under language migration, which it says agentic coding tools can carry out with the business logic preserved.